**Q: Anthropic's comparable company analysis skill fetches the market data itself, doesn't it? I assumed no connectors were involved.**

No, the data arrives through Model Context Protocol (MCP) connections. In the example workflow from Anthropic's December 2025 article on skills and MCP servers, connections to S&P Capital IQ, Daloopa and Morningstar supply live market data. The work alternates in four steps:

1. The skill identifies which data sources to query (discovery).
2. The MCP connections pull live financial data.
3. The skill applies the methodology and formats the output (orchestration).
4. The skill validates against compliance requirements (performance).

Comparable company analysis is a standard valuation method, and the skill is one of Anthropic's pre-built skills for common financial workflows.